**Load-testing a tool over a connection that mcpdo already has open**

When an mcpdo connection to an MCP server is already open, a load test can run against it. For 20 concurrent calls over 30 seconds, set `--load-concurrency` to `20` and `--load-duration` to `30`. These flags have the same meaning as in the MCP Inspector CLI, because both clients share one load-testing engine. With a connection called `@my-server` and a tool called `search`, the mcpdo command is:

```bash
mcpdo @my-server tools/call search query:=mcp --load --load-concurrency 20 --load-duration 30
```